Anthropic's webinar "How Anthropic secures its agents" lists "Contain the blast radius" among its lessons, where blast radius means how far an agent's actions can reach if something goes wrong. It recommends three tools: sandboxes (isolated environments for the agent to run in), egress allowlists (lists of permitted outbound destinations), and single-purpose agent identities. Together they limit what an agent can do, "whatever it's told."